**Q: On Claude Platform on AWS, I take it my "account" for thinking blocks is my AWS account, same as Bedrock?**

No, on Claude Platform on AWS it's your organization. For preserved thinking, the account depends on where you call Claude:

- **Your organization:** Claude API, Claude Platform on AWS, Claude Models on Google Cloud (Anthropic managed), and Microsoft Foundry.
- **Your AWS account:** Amazon Bedrock.
- **Your Google Cloud project:** Claude Models on Google Cloud (Google managed).

This matters for blocks from Claude Fable 5.2, Mythos 5.2, Opus 5.6, Sonnet 5.6, Sonnet 5.5, and Haiku 5.5, which work only in the account that produced them or a linked one. In any other account, the API drops them unbilled, and the request doesn't fail.